**Q: Since moving our document assistant to Claude Opus 5.6, it seems to open and read far more material than a simple question calls for. Can a prompt rein that in?**

Yes, for work other than coding. On some tasks with search or document tools, Claude Opus 5.6 can read more than Claude Opus 5.5 does, sometimes more than the task needs. Add this at the start of your system prompt:

```text
Keep each tool output small. Use narrow search terms and print only the few lines or the one section you need. Widen only if the first look misses. The reader sees only your final answer, not your research, so anything you found and left out is lost to them.
```

It slightly lowered some evaluation scores in Anthropic's testing, so check quality on your own tasks.